**Getting schema-conforming JSON from Claude without prefilling**

When a Claude Messages API response must be JSON of a defined shape, and starting the reply yourself with a trailing `assistant` message (a prefill) isn't an option, close the conversation with a `user` turn and supply a schema. The feature that makes Claude's response follow it is structured outputs. To restrict a value to a fixed set of choices, such as `A`, `B` and `C`, list them in an `enum` within the schema. One exception applies to that restriction: capitalization, on Claude 5.5 and earlier models.